**For a Zoom Events session's livestream settings, I read with GET and change them with PATCH on the same path. Do I have that right?**

You do. The Zoom Events API keeps a session's livestream configuration at a single path and offers two methods on it:

```
GET   /zoom_events/events/{eventId}/sessions/{sessionId}/livestream
PATCH /zoom_events/events/{eventId}/sessions/{sessionId}/livestream
```

Reading the configuration is the operation `getSessionLivestreamConfiguration`, and updating it is `UpdateSessionLivestreamConfiguration`. The casing differs between the two IDs: the read begins with a lowercase "get", while the update begins with a capital "U". The method also differs from some neighboring session resources, since interpreters and polls are created or updated with PUT, whereas livestream configuration uses PATCH.